**Q: We store Claude API Skill IDs in our database. They look like a prefix plus a fixed number of characters, so I was going to use a fixed-width column and a regex check. Safe?**

I wouldn't build on that pattern. In the Claude API, the `id` field of a Skill object is a string that uniquely identifies the Skill, and an example value is `skill_01JAbcdefghijklmnopqrstuvw`. However, the format and length of Skill IDs may change over time. A fixed-width column or a regex matched to that example could therefore reject a valid ID later. Store the `id` that `POST /v1/skills` returns as a variable-length string. It is still the right field to identify a Skill by, since `display_name` is not unique.